When Anthropic has verified the identity of a plugin's developer, the Claude marketplace shows that plugin's developer tier as Verified. One listing with this tier appears in the Marketing, APIs and Websites categories and names Hermoso AI as its maker. That listing is Hermoso Ads Reporting, a read-only plugin for ad reports and website analytics.